Emeka, a data engineer, grouped plugin activity in the Claude platform's beta organization Analytics API and now sees the same plugin on several rows. He wonders whether they are duplicates.

They are separate cuts. In `BetaAnalyticsPluginActivity`, the per-plugin daily install and invocation data, grouping changes what one row represents:

```
group_by[]=user_id        one (plugin, user) per row
group_by[]=rbac_group_id  one (plugin, group) per row
group_by[]=product        one (plugin, product) per row
```

The flat `user_id`, `rbac_group_id` or `product` key on each row carries the cut, and the counts are scoped to it, so Emeka should read each count as belonging to that user, group or product. When he groups by product, only three values appear on this endpoint: `cowork`, `claude_code` and `chat_cowork_unified`.